Maya maintains a Claude Code plugin for her company's backend team. The plugin already holds specialized knowledge about how the team writes up its endpoints, and she wants a slash command that puts this knowledge to work on any file a colleague points at.

The `plugin-commands.md` examples file fits her case. It belongs to the command-development skill of the plugin-dev plugin in anthropics/claude-plugins-official. Its "Skill Integration" example is a command that leverages a plugin skill for specialized knowledge. The file is `commands/document-api.md`, and it begins:

```markdown
---
description: Document API following plugin standards
argument-hint: [api-file]
---

API source code: @$1
```

The `argument-hint` names the expected argument as an API file. `$1` is the first positional argument, and the `@` prefix makes it a file reference, so `@$1` loads the API source into the command.